Halfway through setup, an HR director realizes he cannot answer one of the questions without checking with a colleague, so he passes on it and worries that the hole will be forgotten. The cold-start-interview skill of `legal-builder-hub`, a plugin in anthropics/claude-for-legal, tells Claude to move on but track the skip, telling him that it will be flagged in his profile and can be filled in with `--redo` later.

Before writing the profile and recommending a starter pack of community skills, Claude is to list any skipped or placeholder answers and ask: "Want to fill any of these now, or leave them as placeholders? Your starter-pack recommendation is only as good as the profile." Then it waits. The skill forbids writing the profile with silent gaps, so every placeholder should be a deliberate skip that he confirmed.